**Questions and answers: how Idiolect checks that text sounds like you**

*What does Idiolect promise about its output?*
Idiolect is a plugin for Claude, and its listing claims that, after a user's voice has been captured, every draft or rewrite the connector returns comes back sounding like that user.

*How is that match checked?*
Each draft or rewrite receives a score on a metric named LUAR. It is a voice-fidelity metric, which is to say that it concerns how faithfully the text matches the user's voice.

*Who says that LUAR is validated?*
The description comes from the Idiolect listing, which calls LUAR "a validated voice-fidelity metric." The listing's point is that scoring makes the match something measured and not something guessed.

*Which tools does the plugin expose?*
There are four: `get_my_voice`, `score_voice`, `rewrite_in_voice` and `draft_in_voice`. Scoring appears in the name `score_voice`, and the two kinds of output appear in `rewrite_in_voice` and `draft_in_voice`.

*Does scoring cost anything?*
Scoring text is free in Idiolect, along with capturing a voice and getting a voice card. The Pro tier is what unlocks full ghostwriting.